One contradiction is enough for an adjuster to discount an entire personal injury demand, and if two parts of an automated system disagreed about a fact, no later step would notice. To avoid that, EvenUp fixes the facts a single time, up front, in its Claude-supported AI Drafts product: documents are classified first (a billing statement, a clinical note, an intake form), facts are cited to their source pages, and duplicates are merged before drafting begins.